**Design note: rollout and rollback for an agent moving to Claude Fable 5.2**

*Capacity.* The agent currently runs on Claude Fable 5.1 through the Claude API. On Claude Fable 5.2, it gets a context window of 1M tokens by default, and that figure is also the ceiling. Output is capped at 128k tokens. Token counts follow the tokenizer that arrived with Claude Opus 4.7. Claude Mythos 5.2 has the same three specifications.

*Rollout.* Conversations already in progress can move forward without losing their reasoning, because a switch from Claude Fable 5.1 to Claude Fable 5.2 keeps the existing thinking blocks, which hold the model's earlier reasoning.

*Rollback.* The reverse is lossy. Claude Fable 5.1 can't read blocks written by Claude Fable 5.2, so the reasoning added after the upgrade is dropped on a switch back. The request still succeeds, which means that an alert on error rates won't reveal the loss.

*Risk register.* Four changes from Claude Fable 5.1 can break code, and three of them appear as errors:

| Change in Claude Fable 5.2 | How it appears |
| --- | --- |
| A request fails the prefix check, which tests whether content before a thinking block changed | 400 error |
| Most models can't read its thinking blocks | Blocks dropped, no error |
| A request declares the `computer_20251124` computer use tool | Error on every platform except Amazon Bedrock |
| A Claude Fable 5.2 executor uses the advisor tool (beta) with an advisor other than Claude Fable 5.2 or Claude Mythos 5.2 | 400 `invalid_request_error` |

*Decision.* The rollback plan treats lost Claude Fable 5.2 reasoning as an expected cost of returning a conversation to Claude Fable 5.1.